A pilot is planned at an insurance brokerage: only the enterprise sales channel should try asking Claude about Salesforce deals for the first month. The admin, Luis, intends to save the connection now and restrict it sometime next week.

That order would give the connector a wider reach than the pilot calls for. In Claude Tag, the first credential added for a service such as Salesforce from the **Claude's connectors** tab is on in every workspace and channel the moment it is saved. Since Claude can read accounts, contacts, opportunities, and cases in any channel where the connector is on, every channel would get that access right away. Luis should settle where the new connector applies before saving it, and only then click **Connect**.